**Reading one Python call: what `targets.retrieve` tells you about Claude Tag's data model**

This short Python SDK program touches two resources of the Claude Tag API, a beta for Claude Enterprise organizations only, with the beta header `experimental-claude-tag-2026-10-21`:

```python
client = anthropic.Anthropic()

target = client.beta.organization.claude_tag.bundles.targets.retrieve(
    "btgt_011CZkZpBv9yQd6wKhAr8MnU1CZkZwPd5fSj8tMxUr3ZcH",
    bundle_id="capp_011CZkZjLP1cWxj5EtMmdgbq",
)

print(target.type)
```

**`bundles`.** This part of the chain corresponds to `beta/organization/claude_tag/bundles`, where each Bundle is a `beta_claude_tag_bundle` object. Name, description, and instructions are on that object. The access that the Bundle grants is not.

**`targets`.** One level down is `beta/organization/claude_tag/bundles/targets`, home of `beta_claude_tag_bundle_target`. A Bundle target is the record of a single attachment: one Bundle on one Slack channel or one Slack workspace. A given Bundle and a given channel or workspace can have only one such attachment between them.

**The positional argument.** `btgt_011CZkZpBv9yQd6wKhAr8MnU1CZkZwPd5fSj8tMxUr3ZcH` identifies the target. Treat it as an opaque string. It is a different value from the ID of the channel or workspace, so a Slack ID doesn't belong in this position.

**The keyword argument.** `bundle_id` names the Bundle. It may look redundant next to a target ID, but requests for a target require both values. The returned target can't supply the missing one later either, because the Bundle's ID isn't among the data that a target holds.

**The last line.** `print(target.type)` writes the `type` field of the target that came back.

A function that passes targets around should therefore carry the Bundle ID beside each one, or the next request for that target can't be built.